A request that retrieves a federation issuer (a registered external OIDC identity provider) from the Claude API can carry a version string and an array of AnthropicBeta values, and neither one is mandatory. On the beta Get Federation Issuer endpoint, `GET /v1/organizations/federation_issuers/{federation_issuer_id}`, the string, such as `2026-10-21`, goes in the header named `anthropic-version`. The array of AnthropicBeta values goes in the header named `anthropic-beta`.